The Airfield Directory plugin, listed in the Claude marketplace for general aviation pilots, exposes six tools. Its listing names them in this order:

```
taxonomy_list
airfield_search
airfield_list_by_h3
airfield_get
airfield_weather_get
airfield_webcam_image
```

Five of the six names begin with the prefix `airfield_`, and `taxonomy_list` is the only one without it. The plugin as a whole supplies airfield reports, fees and aviation data.